Two aims justify letting a sponsor look over a trial manuscript: making sure that it is accurate and keeping confidential information protected. How long the sponsor has is not fixed and must be filled in for the study, with 30-60 days offered as an illustration. Patent filing or confidentiality can be grounds for the sponsor to ask for a delay. These review and approval terms come from Section 10.11 of the preliminary protocols that Anthropic's clinical-trial-protocol skill generates.